**How can I see how many tokens my current Claude Code session has burned?**

Type `/usage` at the Claude Code prompt and read the block under the **Session** heading. It looks like this:

```text
Estimated cost:        $0.55
Total duration (API):  6m 20s
Total duration (wall): 6h 33m 10s
Total code changes:    0 lines added, 0 lines removed
Usage by model:
   claude-sonnet-4-6:  1.2k input, 5.3k output, 940.0k cache read, 50.0k cache write ($0.55)
```

You get an estimated cost, two durations (API and wall), and the lines of code added and removed. The per-model row splits tokens into input, output, cache read, and cache write, with a dollar amount for that model. This block is meant for API users, and the cost is an estimate. On Pro, Max, and Ultra it isn't your bill.